**What's actually inside the triage.md file that the claude-for-legal subpoena-triage skill produces?**

Near the top, the template in Anthropic's subpoena-triage skill records the slug, the date served, the entity or registered agent served, the path of the incoming file and the classification. The classification is one of third-party-docs, third-party-depo, party, CID (civil investigative demand) or grand-jury.

Twelve sections follow, in this order: key fields, categories sought, custodians and systems likely implicated, portfolio cross-check, scope and burden analysis, privilege analysis, objections framework, compliance plan, deadlines, immediate actions, recommendation and citation verification.